Ingrid keeps a change log for her school district's software team. Each time a script removes a callback registration from their Claude organization, she wants a log line confirming what happened and to which item, taken from the server's reply rather than from the script's input.

The Claude API's Delete Organization Webhook Endpoint method gives her both pieces. It returns a `BetaDeletedOrganizationWebhookEndpoint` object, which represents a deleted organization webhook endpoint. Its `type` is always `webhook_endpoint_deleted`, and its `webhook_endpoint_id` is a string with the ID of the endpoint that was deleted. Her script can check the first field and write the second into the log.

The call is `DELETE /v1/organizations/webhooks/{webhook_endpoint_id}` with the required header `anthropic-beta: webhooks-2026-10-07`. The feature is in beta, must be turned on by Anthropic for the organization, and is not offered where HIPAA readiness is enabled.